# Code review: forking sessions flagged for review (Python Agent SDK)

The submitted script uses `claude-agent-sdk` to fork each session tagged `needs-review` and then clear the tag.

```python
async def branch_flagged():
    for session in list_sessions(directory="/path/to/project"):
        forked = await fork_session(session.session_id)
        await tag_session(session.session_id, "")
```

**Remove `async` and `await`.** Both `fork_session()` and `tag_session()` are synchronous functions.

**Filter on the tag.** The loop currently forks every session in the project. Entries from `list_sessions()` expose a `tag` field, so compare it with `"needs-review"` before acting.

**Clear with `None`.** The signature is `tag_session(session_id: str, tag: str | None, directory: str | None = None) -> None`, and `None` is the value that removes a tag. An empty string raises `ValueError`. Rerunning the script causes no trouble on the tagging side, since repeated calls are safe and the newest value wins.

**Pass `directory` along.** When it is omitted, both functions search all project directories, although this script already knows the project path.

**Decide on titles.** With no `title`, the SDK derives a name from the original session and follows it with `(fork)`. An explicit title makes these branches easier to recognize.

**Catch the documented failures.** `fork_session()` raises `ValueError` for a session with no messages or an ID that is not a valid UUID. The same exception covers an `up_to_message_id` that is malformed or matches nothing in the transcript, should the script add one later. A session that cannot be found raises `FileNotFoundError`.

```python
from claude_agent_sdk import fork_session, list_sessions, tag_session

project = "/path/to/project"
for session in list_sessions(directory=project):
    if session.tag == "needs-review":
        try:
            forked = fork_session(
                session.session_id,
                directory=project,
                title=f"Review: {session.summary}",
            )
        except (ValueError, FileNotFoundError) as err:
            print(session.session_id, err)
            continue
        print(forked.session_id)
        tag_session(session.session_id, None, directory=project)
```